A build pipeline at a glassware exporter has produced two containers adapted for the company's outbound proxy. The engineer linking Claude to the customs-paperwork tools now has to make the cluster run them.

In the Helm `values.yaml` of a Claude Enterprise MCP tunnel, each image built for a forward proxy is chosen with `repository` and `digest`. The proxy's image, `tunnel-gateway`, goes under `gateway.image`, and `tunnel-client` goes under `tunnel.client.image`. Both blocks join the `gateway` and `tunnel` keys that already exist.

```yaml
gateway:
  image:
    repository: <gateway-repository>
    digest: <gateway-digest>
tunnel:
  client:
    image:
      repository: <client-repository>
      digest: <client-digest>
```

Name a pull Secret under `imagePullSecrets`, and create that Secret ahead of the deployment. After rendering the chart, confirm that the images carry the digests from your build.